**Q: I want to catch up on a public Slack channel without asking in front of everybody. Can Claude do that in a DM, and does it see more from there?**

Claude Tag (Claude in Slack) can answer from a DM if you name the channel:

```text
summarize the last week of #product-feedback
```

It doesn't see more from there. Claude's Slack search covers the workspace's public channels the same from a DM as from a channel, so what the DM gives you is privacy of the answer, not broader reach.

One exception affects where you ask: workspace search is unavailable in channels that include guests. If you need Claude to search the workspace, ask from a DM or from a channel without guests.